A platform engineer needs agent conversations to survive when idle containers are cleaned up, and he would rather not edit the agent's server code.

The Kubernetes tier of the Claude Agent SDK hosting cookbook describes an option that fits. By default `server.py` writes transcripts to `/data`, which sits on the pod's ephemeral filesystem and disappears when the pod is reaped. The option is to mount a PersistentVolumeClaim (PVC) at `/data` instead of the pod's local disk. The gateway, which creates the agent pods, then has to reattach the same PVC when a session returns.

This works with `server.py` as-is. The cost is that each session becomes coupled to a volume in one zone. The cookbook's other option for durable sessions, mirroring `/data` with the SDK's `SessionStore`, does require a change to `server.py`.